An office manager at a small landscaping firm already keeps the company's paperwork in PandaDoc. A colleague has told him the documents can be handled from inside Claude, and he wants to know what he must set up first.

The PandaDoc listing in the Claude Marketplace names the step: connect your PandaDoc account. The listing says that a connected account lets users manage their entire document workflow without leaving the Claude conversation, including creating documents, sending them for signature and tracking them. In practice, he finds PandaDoc in the Claude Marketplace, where the page offers an "Add to Claude" button, and connects the firm's account. From then on, according to PandaDoc's listing, he can make his document requests in the chat, for example asking which contracts are still waiting to be signed.